A marketing assistant at a museum has a gala poster in deep green and gold. She wants the fillable RSVP sheet to look as if it belongs with the poster, and describing shades of green in words seems unreliable.

When Claude creates an interactive PDF form, brand materials and style preferences are the required context, and she supplies them as uploads. Suitable files include a branding guidelines PDF and an event flyer PDF. With reference files or examples like these, Claude can match color, text or layout, so the form feels cohesive with the rest of the event materials. She attaches the museum's guidelines and the gala flyer to her request, then lists the fields that the RSVP form needs.